**Briefing: the March 2026 protocol changes to Zoom RTMS**

Zoom Realtime Media Streams (RTMS) is a WebSocket-based service that delivers live Zoom media to a backend over a signaling socket and a media socket. The zoom-rtms skill, part of the partner-built Zoom plugin in the GitHub repository anthropics/knowledge-work-plugins, records five protocol changes dated March 2026.

1. **Contact Center coverage.** RTMS was extended to audio and transcript scenarios in Zoom Contact Center Voice.
2. **Control over Language Identification (LID).** Transcript media handshakes gained the fields `src_language` and `enable_lid`. LID is on by default. A backend that wants transcription in one fixed language, without automatic switching, supplies `src_language` and sets `enable_lid: false`.
3. **One participant's camera.** Setting `data_opt` to `VIDEO_SINGLE_INDIVIDUAL_STREAM` makes RTMS stream a single participant's camera feed. The mode carries only one participant at a time, and each new `VIDEO_SUBSCRIPTION_REQ` replaces the earlier selection.
4. **Graceful shutdown from the client side.** A backend that wants to finish a stream cleanly can send `STREAM_CLOSE_REQ` over the signaling socket and then wait for `STREAM_CLOSE_RESP`.
5. **A longer media keep-alive.** The keep-alive timeout on the media socket went from 35 seconds to 65 seconds. The skill notes that signaling stays at around 60 seconds.

The skill pairs the longer timeout with a warning: RTMS does not reconnect automatically, so the developer has to write the reconnection logic.